A firmware developer's project pulls in a shared driver library as a git submodule at `vendor/drivers/`. The library ships its own procedures under `.claude/skills/`, but Claude Code doesn't offer them and instead shows this message:

```text
that repository isn't trusted yet
```

The procedures are skills, folders with a `SKILL.md` file of instructions that Claude uses when relevant or that a person invokes with `/skill-name`. The message means that Claude Code skipped the skills because they belong to another git repository. A submodule is one such case, and a repository cloned into a folder inside the project is another. Having trusted the main project doesn't settle it: to use the driver library's skills, the developer has to trust the `vendor/drivers/` repository separately from the project that contains it.